`status` and `previous_status` on the `org_security_control_attestation_updated` activity of the Claude Compliance API (`GET /v1/compliance/activities`) share four values: `accepted_risk`, `completed`, `control_failed` and `unspecified`. `accepted_risk` means that an administrator attested that the organization accepts the risk of not meeting the security control. `completed` means the administrator attested that the organization meets the control. `control_failed` means the administrator attested that the organization does not meet it.